Keeping a team's record of customer feedback current means getting customer emails and call notes into the platform that holds it. One way to do that is to share the email or the notes with Claude, which logs them as feedback in Productboard, the product management platform. This use is described in the Claude marketplace listing for the Productboard connector.